# Case study: three space-saving routines in one harness

A coding assistant on Claude Fable 5.1 has accumulated three routines that shrink its Claude API requests. The model has preserved thinking, so a replayed `thinking` block depends on the system prompt, tools and messages before it. The maintainers capture real request bodies and run `prefix_diff.py`, the Python script that compares each request with the next.

**Routine A deletes the oldest exchange.** The attribution line, which locates an edit by path, reads:

```text
messages[1..2] removed (assistant, user)
```

Whole turns that were already sent are gone, which is an edit.

**Routine B removes last turn's reminder block.** The path now reaches into one message:

```text
messages[2] (user) content[1] (text) removed: {"text":"<reminder>Answer in one sentenc...
```

This is an edit too. The same addressing covers the system prompt, where an added current-time stamp shows as `system[0] changed at char 53`.

**Routine C drops the longest thinking block.** The messages are otherwise intact, yet the script prints `CHAIN-BREAK`. That line fires when already-sent turns come back with thinking blocks changed in a way the API rejects. The longest block happened to sit between two others, and removing a middle block fails the block after the gap. Reordering blocks has the same effect.

**The repair for C.** The API accepts kept blocks that form a contiguous window of the original sequence, so the routine is changed to drop thinking blocks from the front, from the back or from both ends. That allowance concerns thinking blocks and does not excuse routine A, which removes messages.

**If the line returns.** A gap or reorder is not the only trigger. In a conversation that has been summarized, `CHAIN-BREAK` also fires when the summarized messages have not been removed, so the maintainers check for that next.